**Detecting an overload termination without text matching**

Recognizing that a run ended because of repeated 529 overload failures does not require searching the message text. From release 0.3.223 of the Claude Agent SDK for TypeScript, the result message for such failures included the status as a field, which a consumer can test directly. The field and value to look for on the result message are:

```ts
api_error_status: 529
```